Parish registers and census pages run long, and a genealogy site's record tool returns them whole. The founder's cost spreadsheet multiplies the size of every returned record by the input token price, and the projected total looks alarming.

That formula overcounts when the site uses programmatic tool calling, the Claude API feature in which Claude calls tools from code running in a code execution container (`code_execution_20260120` or later). Tool results returned to programmatic calls do not count toward input/output token usage. For these calls, two things do count: the final code execution result and Claude's response. If a script reads 200 records and prints three matching ancestors, the three printed matches are counted and the 200 records are not.

The spreadsheet needs one more line, because programmatic tool calling uses the same pricing as code execution.